Since Anthropic's donation announced on Oct 22, 2026, Agent Skills and the Model Context Protocol have shared one home. Agent Skills, an open standard for supplying agents with specialized knowledge and workflows, went to the organization that also houses the protocol. That organization sits under the Linux Foundation and is called the Agentic AI Foundation.